**Q: Heard Claude can report on how it's getting along as part of a response. What's that called, and will every model do it?**

The name is progress updates, a Claude Platform feature related to thinking. They reach you as blocks within the Claude API response, and those blocks can be streamed. Don't count on them universally, though: whether progress updates get written depends on which Claude model you use. Confirm that your model writes them before building an interface that relies on them. The Progress updates reference page lists which models do, and it also explains where the blocks sit in the response, how they stream, and how to handle a response that stops early.